**Briefing: Group sharing for skills on Claude Enterprise**

On August 13, 2026, Anthropic announced in the Claude changelog that Claude Enterprise organizations can share a skill with a whole group. The feature was released in beta, and the changelog entry was filed under IT and admins for Enterprise accounts.

**What changed.** Group sharing was not new to Claude Enterprise. Users could already share projects with groups, and the August update extended the same ability to skills. The announcement showed a share dialog listing Mila as the owner and a group named Store Operations with "Can view" access.

**Condition for use.** The feature depends on an admin. It works once an admin has done two things: turned on group sharing for skills, and allowed sharing with the particular group in question.

**Which groups are available.** The groups offered for sharing are the ones the organization already uses. Access to a shared skill follows each group's membership as it changes, so the people who can reach the skill shift as members join or leave.

**A limit on membership.** Only direct members of a group count. A nested group, meaning a group placed inside another group in the organization's identity provider, is ignored when Claude determines who has access.